Replying just before the timestamp on a paused response can still be too late. On the Claude API, when Claude calls a tool from code (programmatic tool calling, available with code execution tool version `code_execution_20260120` or later), that code waits only about 4 minutes for the result. The timestamp, named `expires_at`, lies beyond this timeout and does not mark the application's deadline. A tool that runs slowly may need a quicker implementation, and its result should go back as early as possible.